A contractor joins a fintech team and receives a key issued by the company's LLM gateway, a proxy between Claude Code and the model provider. She puts the key in `ANTHROPIC_API_KEY` and points `ANTHROPIC_BASE_URL` at the gateway. When she runs `/fast`, Claude Code answers `Fast mode is currently unavailable`.

The key's format explains it. While `ANTHROPIC_BASE_URL` points at a gateway and the key isn't in the format of an Anthropic API key, Claude Code doesn't send its fast mode availability check at all. With no earlier successful check cached, it assumes fast mode is unavailable.

Setting one environment variable before starting `claude` resolves this:

```bash
export CLAUDE_CODE_SKIP_FAST_MODE_NETWORK_ERRORS=1
```